**Two dots in a package value break marketplace validation**

Suppose a Claude Code marketplace maintainer runs `claude plugin validate` and gets this error for a plugin pulled from npm:

```
plugins.i.source: Invalid input
```

One thing to search for is the sequence `..` inside the package value. In `marketplace.json`, those two dots are enough to make the entry's source object fail, and the validator answers with its generic no-match message. The field involved is `package`, on a source whose type is `npm`.